**Which part of a conflict error is safe to branch on?** *I'm adding a conflict handler to a Python client for Claude Managed Agents. I could test the status or grep the text.*

Test the status. A conflict on a Managed Agents (beta) endpoint, meaning a request that clashes with the current state of the resource, arrives as HTTP 409. The `message` string inside the body's `error` object is descriptive text whose wording can change, so never use it for detection: a match that works today could stop matching later.

```python
def is_conflict(status_code: int) -> bool:
    return status_code == 409
```

You can still log `message` for a person to read, alongside the `request_id` from the same body.